A code review bot inside a desktop editor shows a spinner while Claude Opus 5.6 studies a large change. Users complain that the spinner tells them nothing, so the developer has been rotating hard-coded captions such as "Reading files" that have no link to the real work. He tried showing thinking summaries, but they arrived after the wait was already over.

Thinking titles fit this need. On Claude Opus 5.6 and Claude Sonnet 5.6, a summary comes only when a block's reasoning has ended, so it can't describe work in progress. To show what Claude is working on, the request asks for titles instead of summaries by setting `display` to `"titles"` in place of `"summarized"`. In the stream, each `thinking_delta` event that has text carries one thinking title. The bot can replace its invented captions with the latest title it receives.